Self-hosting and Legacy ZDR appear together in the one exception to a data handling rule of Claude Managed Agents: the exception is for self-hosted Managed Agents under Legacy ZDR. Outside that case, an agent's use of dynamic workflows (the beta feature for writing and starting programs that run many agents) is not eligible for zero data retention, which is abbreviated ZDR.